**Specifying proxy ports for the TypeScript Agent SDK sandbox**

Proxy ports for network requests can be set as part of the TypeScript Agent SDK's sandbox network configuration, which applies to sandboxed Bash commands when the sandbox has `enabled: true`. There is one numeric setting per proxy protocol, and neither has a value (`undefined`) until you provide one. Both are written under `sandbox.network`, an object of type `SandboxNetworkConfig`. For a SOCKS proxy the field is `socksProxyPort`, and for an HTTP proxy it is `httpProxyPort`.